An oncology researcher is considering a binder for a tumour target and asks whether its grip might change in a more acidic environment. The Binder Gauntlet skill, Anthropic's tool for designing and checking de novo miniprotein binders in the anthropics/life-sciences repository, handles this in the charge part of its developability checks reference. The histidine (His) count is reported twice, once for the whole binder and once for the interface with the target. The reason given is pH-sensitive binding, since tumour and endosomal pH are acidic. Alongside the His counts come the pI (isoelectric point) and the net charge at pH 7.4. Those two values are computed with biopython ProtParam, or alternatively with the Henderson–Hasselbalch equation using standard pKas.